For a fitness-tracker app, the plan is to let an agent propose dependency upgrades on side branches while `main` stays out of its reach. The release manager also wonders whether the agent could tag versions and clean up old branches.

On a self-hosted Claude Managed Agents server, pushes are governed by `git.allowed_push_refs` (`CMA_GIT__ALLOWED_PUSH_REFS`). It has no default, and until it is set agents can't push. Each entry sits under `refs/heads/`. An entry with a trailing slash, such as `refs/heads/upgrades/`, opens every branch beneath it. An entry without one, such as `refs/heads/staging`, opens that single branch. Listing only `refs/heads/upgrades/` gives the team what it wants.

Tagging and cleanup can't be handed to the agent's pushes, whatever the list says. The server always refuses a push that deletes a branch, and any push that changes something other than a branch, such as a tag.